**Comparison: typed rates and pasted credentials in Claude for Manufacturing onboarding**

Two kinds of value can end up in the chat while the `onboarding` skill of the Claude for Manufacturing plugin is running: commercial rates, such as labor rate or margin, and credentials, such as API keys and client secrets. The skill gives Claude different instructions for each.

| | Commercial rate typed by the user | Credential pasted by the user |
|---|---|---|
| Accepted in conversation | Yes, into the approval draft, unless the rate is already set in the environment | Never |
| Where it belongs | The value goes to `rates_path`, and the profile at `profile_path` holds its state only | Connector settings |
| Times shown back | Once, in the draft's internal rates section | None, in whole or in part |
| Check before sending | Any typed rate number outside that section | Any run of eight or more characters from the pasted value |
| If the check finds one | Rewrite the reply | Rewrite the reply |

A rate's single appearance excludes the sentence that asks for the yes, the confirmation after the write, the setup summary, the config profile page and the gaps list. The two files are those that `plant_setup.py find` names, and they are never written to the export folder. If nothing is writable, Claude is to say so, print both, and stop.

A pasted credential calls for three plain statements: it should be rotated because it has touched the transcript, nothing was done with it, and connector auth happens in Claude's connector settings. The value may not be quoted, put in code formatting or included in the rotation instruction. Claude refers to it as "the token you pasted" or "the secret you pasted."